**What actually spends context when a Skill is in use**

Two kinds of events involving an Agent Skill's bundled files add tokens to Claude's context window: Claude reading a file, and a script returning output. A large file that sits unread adds nothing, and neither does the source code of a utility script that Claude runs through bash. Authors therefore have room to be thorough, and the guidance is to bundle comprehensive resources: full API documentation, many examples and big datasets.